`CMA_AGENT_IDENTITY__ISSUER` and `CMA_AGENT_IDENTITY__KEY_FILE` give the `export-issuer` command of self-hosted Claude Managed Agents the issuer URL and the signing key's path. The command writes the public keys that verify agent identity tokens to `issuer-files/.well-known/`.

```bash
CMA_AGENT_IDENTITY__ISSUER=https://agents.example.com \
CMA_AGENT_IDENTITY__KEY_FILE=./agent-identity/signing-key.pem \
  ./cma-server export-issuer -out issuer-files
```

Serve `issuer-files` at the root of the issuer's hostname with the content type `application/json`. Repeating key creation and this export can publish another key, after which receivers refuse your servers' tokens.